**Why Claude Code fails closed on a broken policy document**

Claude Code can't enforce policy it is unable to parse, and launching anyway would leave sessions outside the organization's controls. So when a deployed managed settings document exists but isn't parseable as a JSON object, Claude Code stops at startup with exit code 1, even if a different admin source supplies a valid policy. The printed line looks like this:

```text
/Library/Application Support/ClaudeCode/managed-settings.json: Managed settings document could not be parsed as a JSON object; none of its settings are in effect. Fix or remove it.
```